**How does the code inside the Vercel Sandbox authenticate to Anthropic?**

In the Vercel self-hosted sandbox quickstart from anthropics/claude-quickstarts, the script running inside the sandbox is `runner/runner.mjs`. It reads the `ANTHROPIC_WORK_SECRET` environment variable, decodes the sessions token from it, and builds the Anthropic client with that token. It then calls `handleItem()`, the per-item form of the TypeScript SDK's `EnvironmentWorker`, which services the one work item that something else has already claimed. The sessions token is scoped to that single session, so a leaked one cannot claim another session's work. By default, the environment key stays in the Vercel Function and does not go into the sandbox.